**Q: If I add the same turn-scoped reminder after every round of tool results, won't Claude end up reading twenty copies? I was going to delete the old ones each time.**

Leave them all where they are. A turn-scoped reminder is a `role: "system"` message with `clear_at: "next_user_message"`, available in the Claude Messages API beta under the header `mid-conversation-system-clear-at-2026-08-21`. The model receives only the copies positioned after the last user message in `messages`. Each new round of tool results arrives in a user message, which clears all the copies before it. With one reminder appended per round, the model sees just the newest one. The older copies sit in the array without rendering, so nothing accumulates.